When a business document needs to enter a workflow, go to a person for review, be sent out for an e-signature or be put under a legal hold, Claude can take that step through a plugin in the Claude marketplace. All four actions appear among the capabilities listed by PaperOffice, a document management system whose plugin connects Claude to the user's company account.